**A checklist for a template picker**

Testers of Marcus's meeting-notes app keep sending the same complaints. They can't find the canned workflows, the names tell them nothing, a mistyped date goes through unnoticed, and nobody can see what text is actually given to the AI.

Those canned workflows are Model Context Protocol (MCP) prompts, reusable templates that a server provides and a user invokes. MCP version 2026-07-28 names four key principles for an application's prompt interface, and each one answers a complaint:

- Available prompts are easy to discover.
- Each prompt has a clear description of what it does.
- Arguments are entered naturally and validated.
- The prompt's underlying template is displayed transparently.

Marcus can list prompts with `prompts/list`, show each prompt's `description`, check input before sending it, and let users view the template. Because prompt arguments have no types and every value is sent as a string, the argument's `description` is where the expected format is stated.